**A zero in `cache_read_input_tokens` always means I altered my prompt somewhere, doesn't it?**

Not always, and Claude API cache diagnostics can show the difference. Send the previous response's `id` as `diagnostics.previous_message_id` and look at the `diagnostics` field that comes back. If it is `null` while `usage.cache_read_input_tokens` is low or zero, your two requests match. The prompt cache simply had no entry to read, for one of two reasons: the entry had expired, or the prompt is shorter than the minimum cacheable length.

In that situation, diffing your system prompt or tools won't help, so check the time between requests and the prompt's length. This interpretation needs a real `previous_message_id`. On a first turn with `null`, the same values are normal because the cache is being written.